**Q: My uploads are titled "Amendment No. 1" and "Second Amendment". I figure the amendment-history skill won't make me confirm the order for files like that. Correct?**

Correct, provided none of three conditions applies. For directly uploaded files, the amendment-history skill in the commercial-legal plugin of Anthropic's claude-for-legal repository tells Claude to infer the order from titles such as "Amendment No. 1", "Second Amendment" or "Addendum A", or from dates in the filename or document header, and to proceed without asking. It calls for your confirmation only if filenames give no indication of sequence (as with "agreement-final.pdf" or "agreement-markup.pdf"), if dates are absent from both filenames and document headers, or if two documents appear to be the same amendment version.